**I always lower `temperature` to tighten up summaries. What value should I use with Claude?**

That habit is out of date. The Claude Cookbook guide "Summarization with Claude" (published August 7, 2024) notes that sampling parameters such as `temperature` are not supported on current Claude models. The request parameter it recommends tuning for better summarization is `max_tokens`.

One of the guide's Python summarization calls sets `max_tokens` and passes no sampling parameters. Here `client` is the guide's API client and `prompt` holds the summarization instructions and document text:

```python
response = client.messages.create(
    model="claude-sonnet-5-5",
    max_tokens=8192,
    messages=[{"role": "user", "content": prompt}],
    stop_sequences=["</summary>"],
)
```

Adjust `max_tokens` as one step of iterative improvement, and leave `temperature` out of requests to current Claude models.